`StopDetails` is a structured field on a Claude API message response in the Anthropic Go SDK. The response includes it when `StopReason` equals `anthropic.StopReasonRefusal`, which means the request was refused. Its `Category` and `Explanation` fields describe that refusal and are read after checking the stop reason.

```go
if resp.StopReason == anthropic.StopReasonRefusal {
    fmt.Println("Category:", resp.StopDetails.Category)
    fmt.Println("Explanation:", resp.StopDetails.Explanation)
}
```